`directory-checklist.md` is a reference file in the `build-mcp-app` skill, one of three skills in the `mcp-server-dev` plugin in the GitHub repository anthropics/claude-plugins-official. The skill adds interactive UI widgets, such as forms, pickers and confirm dialogs, that render inline in chat. The file, titled "Connector-directory submission checklist", is a pre-flight list to run through before submitting a remote MCP app to the Claude connector directory. It states: "Each item is a hard review criterion."